# Worked example: two GitHub repositories in one Claude project

Priya is learning a web service whose server and client library live in separate GitHub repositories. She uses Claude's GitHub integration with a project, a workspace whose chats share background documents. Her project is private (not shared with anyone), which GitHub content requires.

**Adding the server.** In the project knowledge section she selects **+**, then **GitHub**. Her GitHub account isn't connected to Claude yet, so she is sent to GitHub to sign in. Afterward she searches for the server repository, marks the folders she wants in the file browser, and selects **Add files**. The content joins the project's knowledge.

**Adding the client.** A project can hold several repositories, provided the selected content fits within Claude's context window. Priya pastes the URL of the client repository, which is private, and the **Add content from GitHub** dialog reports: "Claude cannot access that resource. If you know that it exists, you may first need to grant or request access here." She follows the **here** link to the Claude GitHub App installation page on GitHub, grants access, and picks the repository a second time before adding its files.

**Asking.** She asks, "Where is the retry logic, and what happens when it gives up?" Her next question is "Explain how request authentication works in this repository."

**Adjusting the selection.** Priya realizes that she left out the server's authentication folder. She opens the project, selects the server repository in project knowledge, chooses the files and folders Claude should read, and selects **Update**.